**Q: Designing onboarding for an assistant that operates the desktop through Claude. Where does the risk notice go: before activation, or is a help-center article enough?**

Before activation, and a notice alone doesn't cover it. A product that enables Claude's computer use tool should do two things first: inform end users of the relevant risks and obtain their consent. The tool takes screenshots and controls the mouse and keyboard, and its risks differ from those of standard API features, growing when it interacts with the internet. Prompt injection is one to explain: instructions on a webpage or in an image might override yours or cause mistakes. Put the explanation and the consent step ahead of turning the feature on.